A freight company runs its own deployment of Claude Managed Agents, and its dispatch agents need to call an internal shipment-tracking tool server. The developer's first idea is to paste one shared password into every agent.

Self-hosted Claude Managed Agents has a token flow for this, built on workload authorization grants. The deployment signs a grant and trades it at an OAuth authorization server for an access token to the MCP server, the Model Context Protocol server that hosts the tracking tools.

Two parties have setup work. The authorization server's administrator trusts the deployment's issuer URL and key set, checks every grant, and issues short-lived bearer tokens. The MCP server's owner publishes metadata that names the authorization server, and verifies or introspects each token before acting on a request. Both servers need this setup to accept the flow.